Nolan appears mostly in tribal court. Intake forms rarely have a box for his work, and he expects a privacy tool's setup to push him into the nearest wrong category.

The `cold-start-interview` skill of the privacy-legal plugin, part of Anthropic's claude-for-legal GitHub repository, plans for this. It lists international arbitration, public international law, amicus-only work, academic consulting, pro bono panel, tribal court, military justice and maritime as examples of practices the standard categories miss. In such cases it tells Claude to invite a description in the user's own words: what they do, who for, what jurisdictions and forums, and what the work looks like.

Claude is then to build the profile from that description and flag which template fields were filled, adapted, or left empty because they don't apply. The skill's reason: "A profile built from a forced fit is worse than a sparse profile built from what's actually true."